**Q: "Couldn't save your login" in Claude Code. Fix? We have Macs and non-Macs.**

The steps depend on the platform:

- **macOS:** unlock the login keychain first, then run `/login` again.
- **Other platforms:** run `/login` again.

The error means the claude.ai sign-in went through but Claude Code couldn't save the result to its credential store, leaving the login incomplete. The Mac has the extra step because its login keychain can lock, such as on sleep or idle, after Claude Code has already read or saved credentials there in the same session. The wording varies; `Couldn't save your login. Try logging in again.` is one of its forms.